Before writing any parsing code, Dmitri, a backend engineer at a travel agency, likes to know exactly what comes back from a call. His admin dashboard will show the contents of each Claude Tag Bundle, which is a holder for Plugins, and he needs to define a record for the reply.

The Claude API's beta Get Bundle Plugins endpoint, `GET /v1/organizations/claude_tag/bundles/{bundle_id}/plugins`, returns a `BetaClaudeTagBundlePlugins` object with three fields:

- `type`, which is always `"bundle_plugins"`
- `bundle_id`, a string starting with `capp_` that identifies the Bundle
- `plugin_ids`, an array of strings holding the Plugins' identifiers

Dmitri's record therefore needs one constant, one string and one list of strings. His dashboard can key each row on `bundle_id` and display the entries of `plugin_ids` beside it.